Tomás maintains a GitHub Actions workflow and wants only his own company's repositories, not other customers of the same service, to obtain Claude API tokens. His draft rule checks nothing but the branch name.

Claude API federation rules on well-known shared issuers must constrain tenant identity. Those issuers are GitHub Actions, GitLab, Buildkite, Terraform Cloud and Google. When Tomás creates the rule with `POST /v1/organizations/federation_rules`, its `match` object can pin the tenant in any of three ways: an identity-bearing claim, a tenant-pinning subject prefix such as `repo:YOUR_ORG/...`, or a CEL condition that references one of those identity claims, for example `claims.repository_owner`.

He picks the subject prefix, where a trailing `*` makes it a prefix match on the token's `sub` claim:

```json
{
  "match": {"subject_prefix": "repo:my-org/*"}
}
```